A community theatre's sign-up form keeps collecting mistyped addresses, blank names and two accounts for the same person. Henrik, the volunteer who maintains it, is about to rebuild the backend with a coding assistant and wants to name the checks up front.

Anthropic's guide "Scaling agentic coding across your organization" includes a sample prompt asking Claude Code to build a user-management REST API, and its validation requirements (the checks applied to incoming data) make a ready list:

- email format validation with a proper regex, a text-matching pattern
- required-field validation for all inputs
- data type validation and length constraints
- duplicate email prevention
- password confirmation matching during registration

Three of these line up with Henrik's problems: malformed addresses, empty fields and repeated accounts. Putting all five in his request makes each one an explicit part of the job.